Included API credits, the monthly allowance that comes with a Claude Max, Ultra, or Team plan, work only with the Claude API on Claude Platform. No cloud platform offers them. The exclusion holds even for a developer who uses the Claude Console together with a cloud platform, because using the Console doesn't make the credits available on that platform.